**Extended thinking (Claude Code)**

Extended thinking is the step-by-step reasoning a model performs in Claude Code before it responds. There are two ways to control it. The effort level setting adjusts it, and that setting is supported on Fable models, Opus 4.6 and later, Sonnet 4.6 and later, and Haiku 5.5. On models that have a fixed thinking budget, `MAX_THINKING_TOKENS` caps the number of thinking tokens.